**Q: When the data-consolidate skill in Claude for Manufacturing finds a bad row, does it just clean it up and move on?**

No. The data-consolidate skill in Anthropic's Claude for Manufacturing plugin, which joins a plant's systems and exports into one dataset, never fixes an integrity failure silently. Its integrity checks run in code, on every row, after the join is done. When a row fails a check, the failure is written as a named value in that row's `integrity_flags`, for example `end_before_start`. Each flag is counted in the figures block and reported with example rows. These flags are separate from the skill's mismatch classes: none of them is a mismatch class. A single row can fail several checks and so carry more than one flag.